Dun & Bradstreet said the world's largest financial institutions rely on its Commercial Graph and D-U-N-S Number as the global standard for business identity and relationships. Bringing them into environments like Anthropic's Claude, the company said, ensures that AI systems and agents operate on verifiable data, understand real-world connections and deliver the deterministic, auditable outcomes required in financial workflows. Dun & Bradstreet added that its own team members are using Claude in their workflows.